Suppose a tool can send an `Authorization: Bearer` header but has no support for AWS Signature Version 4 (SigV4) request signing, and you want it to call Claude Platform on AWS. You could create a long-lived key in the AWS Console and give it to the tool. For this kind of handoff, which also covers LLM gateways and serverless functions running as separate processes, you can instead derive a temporary token from the AWS credentials you already have. That token is called a short-term API key.